A project with API keys or environment values on disk can keep those files away from Claude's file tools in Claude Code. Matching files disappear from search results and file discovery, attempts to read them are denied, and the Edit and Write tools are blocked on their paths. The setting that does this is `permissions.deny`, an array of rules such as `Read(./.env)` in a settings file. It does not cover everything that runs on the machine: a script that opens the file on its own still gets through unless the sandbox stops it.